**Weird one: I swear Claude posted that it got disconnected in our Slack thread, I went for coffee, and now the message is gone. Did somebody delete it? Should I ping it again?**

Claude removes that message itself when the problem clears. In Claude Tag, a disconnect message ("I got disconnected partway through and may not have finished" or "I lost my connection") appears when the sandbox machine running the thread's session stops partway through a turn. If that same machine comes back, Claude takes the message out of the thread, and there's nothing for you to do.

A restart on a fresh machine looks different. In that case Claude keeps the message and edits it to say that it restarted.